**I spend most of my day in design and music software. Which of those programs can I actually hook up to Claude?**

Anthropic's Claude changelog announced a set of new connectors for creative tools, so that people can connect Claude to the software they already make things in. The connectors cover Ableton, Adobe for creativity, Affinity by Canva, Autodesk Fusion, Blender, Resolume Arena and Wire, SketchUp, and Splice. A connector here is the link between Claude and one of those products. If your work happens in any of them, there is a connector for it, and what that connector does depends on the tool.